Sorting key usage into "ours" and "not ours" is easy for a moving company's cost-estimate chatbot team. What they lack is a value to compare the second pile against.

Their workspace on Claude Platform on AWS uses Enterprise Frontier Safeguards (EFS), which is in beta, with a customer-managed key: an AWS KMS key that they created and registered with Anthropic. The key policy allows one AWS service principal for this purpose, `aws-external-anthropic.amazonaws.com`. Once the key takes effect, AWS CloudTrail shows `Encrypt` or `Decrypt` calls on it, and every call from outside the team should carry this field and value:

```text
userIdentity.invokedBy = aws-external-anthropic.amazonaws.com
```

An outside call showing some other caller is a reason to contact the Anthropic account team.